**Retrieval metrics for summary indexing plus re-ranking**

Summary indexing plus re-ranking, the Level 3 pipeline of the July 2024 Claude Cookbook guide on Retrieval Augmented Generation (RAG), was measured on retrieval separately from end-to-end answer quality. Its recorded averages were:

- Precision: 0.4367
- Recall: 0.6933
- F1: 0.5359
- Mean Reciprocal Rank (MRR): 0.865

These values belong to one recorded run in which Claude 3 Haiku handled generation and Claude 3.5 Sonnet served as the judge. Current models will yield different absolute numbers.